A grant-writing service is choosing where to buy Claude. It has a quick proofreading endpoint built on direct model calls, and it plans an agent that assembles whole applications in Managed Agents. Both should reason before answering, and the founders want a single platform for the pair.

The feature involved is thinking, Claude's working-out ahead of its answer. Three platforms list it for both the Messages API and Managed Agents, each with all models:

* Claude API
* Claude Platform on AWS
* Claude Models on Google Cloud (Anthropic managed)

Any of the three suits the plan. Usage differs by product: the Messages API has thinking on by default and takes a `thinking` field, while Managed Agents keeps it always on and has no such field. The remaining platforms list thinking for the Messages API only.